A business team with no legal background receives Claude's summaries of a dozen agreements. Since these readers are not legal experts, the text should be clear, easy to follow, and free of legal jargon that might confuse them. Since there are several documents, every summary should keep one structure and one approach. The first expectation is the readability criterion, and the second is the consistency criterion.